**Q: I've just started with the quote-build skill in Anthropic's Claude for Manufacturing plugin. Why does it annotate every figure instead of just giving me a price?**

A: The skill's cost buildup reference says "cost basis shown" is the whole point of the skill, so every line of a quote carries its source and its assumption. An estimator will not trust a number with no derivation and cannot defend it to a customer. The reference calls a quote that says only *$14,720* useless. A quote that says *$14,720, of which $6,100 is material at the price we paid on PO-8841 in June, plus 8% scrap allowance* is usable and defensible, and it can be handed to a manager without anyone re-deriving it.